Term starts Monday at a language school network, and a developer is writing the job that invites hundreds of tutors to its Claude Enterprise (claude.ai) organization and then checks each invitation's state. He wrote a single throttle for all calls and is unsure what number to give it.

The Admin API has two limits, so the job needs two throttles. Invite creation, `POST /v1/organizations/invites`, is allowed 1,200 requests per hour under a limit of its own. The other Admin API endpoints share one limit of 100 requests per minute for each organization, which covers the status checks along with member, group and role calls.

Because the per-minute limit applies to the organization, other scripts running for the school draw on it too. A request over either limit returns 429 Too Many Requests, the signal for the job to slow down and resend.